**Wait for confirmation before the first patient record**

A healthcare developer wants Claude Opus 5.6, which requires 30-day data retention unless the organization qualifies for zero data retention, to process protected health information (PHI) on the Claude API. To do this with retention, the developer begins by contacting the account team or Anthropic support, then holds back every piece of PHI until one of them confirms that the setup is ready. The setup to ask about is a separate HIPAA-ready organization.